**Commands to swap from the new Compose stack to the old one?**

*Self-hosted Claude Managed Agents, Docker Compose, prep work finished. What do I run, and from which folder?*

Begin in the new Compose directory. Stop the sandboxes, then take down the rest of the stack:

```bash
docker compose stop sandbox
docker compose down
```

Move to the old Compose directory, where the stack ran before the upgrade, and start it:

```bash
docker compose up --build -d
```

That last command waits until the server is ready. Should it fail, run `docker compose logs`. A log containing `cannot downgrade` means you stop the redeploy and restore a database backup.